Writing up a risk assessment, an analyst at a shipping firm needs to state how firmly Claude Code stops an employee's plugin from rewriting personal settings. She asks whether she can call the barrier complete.

She cannot. The hold on such writes comes from `sec-default`, the built-in mod that keeps organizational policy out of reach of the plugins a person installs, and the hold is best effort. It covers no direct write of a managed file either. Two limits are known alongside the option `allowModsToWriteUserSettings`, which opens the user settings file to a person's mods.

First, a user file that links to a project, local or managed file opens that file. Second, the config folder is taken as first read, so a `HOME` set before the first read moves the folder. That `HOME` can come from a settings `env`, or from a mod ahead of a reload of `sec-default`.